**Decision guide: which Swagger API tool fits the task**

Swagger's listing in the Claude marketplace describes what Swagger can do with APIs and names six API tools. This guide pairs each described capability with the tool whose name corresponds to it. The capabilities are the listing's claims, and the pairings are inferred from the names.

**You need to find out what already exists.** The listing says Swagger can explore and search your API library with full context. The matching names are `search_apis_and_domains` for searching and `get_api_definition` for retrieving a definition.

**You have only a description in words.** Generating APIs from natural language is one of the stated capabilities, and `create_api_from_prompt` is the tool named for it.

**You want to add or change an API.** Creating and managing API definitions is part of the description. One tool name, `create_or_update_api`, covers both adding and changing.

**You want to know whether a specification follows your organization's rules.** Swagger is described as validating specifications against organizational governance policies. The closest name is `scan_api_standardization`.

**You know an API is non-compliant.** The listing claims that Swagger can automatically standardize and fix non-compliant APIs, which corresponds to `standardize_api`.

**You are ready to document the result.** At this point the task moves beyond the six API tools. The listing also says that Swagger can create, manage and publish documentation portals, and it names separate tools for portals.